Scanners at a warehouse loading dock send photos of damaged labels to a Rust service, which asks Claude what the label says. When a call stalls, the worker holding the scanner just stands there, so the developer has wrapped every call in a hand-written timer.

The Anthropic Rust SDK (in beta) has this control built in. Requests time out after 10 minutes by default, and `timeout()` changes the limit in either of two places:

```rust
// One limit for every request from this client
let client = ClientBuilder::from_env()
    .timeout(Duration::from_mins(1))
    .build()?;

// A tighter limit for the dock scanners' call
let message = client
    .messages()
    .create(params)
    .timeout(Duration::from_secs(20))
    .await?;
```

Timeouts are among the errors that the SDK retries by default, up to two times, so `max_retries()` also affects how long the worker waits.